**Delete under Storage destinations in the Claude Console**

**Delete**, in a row's menu under **Storage destinations**, removes a storage destination from the Claude Console. A storage destination is Anthropic's record of the bucket you connected for customer-owned storage, part of Enterprise Frontier Safeguards (beta). Use it on a destination that shows **Needs setup** or **Ready**. The bucket itself and Anthropic's grants remain in your Google Cloud project afterward.